`bootstrapHeadersHelper` is a string configuration key in Claude Desktop, available since version 1.32885.1. Its value is the absolute path to an executable that prints a JSON object of HTTP headers for requests to the bootstrap server, the HTTPS endpoint an organization hosts to return each user's configuration. Example output:

```json
{"Authorization": "Bearer …"}
```

Claude Desktop runs the executable with no arguments and reuses what it prints for a few minutes. The printed headers are merged over the static ones in `bootstrapHeaders`, and the helper's value wins where the two overlap. The key can be set only in an MDM profile or the local configuration file.